Protecting student data, handling data responsibly and working through ethical gray areas are concerns that come up when a teacher brings AI into daily practice. Claude Academy's "AI Fluency for pK–12 educators" addresses them by combining two of the four competencies in its 4D Framework. That combination, aimed at ethical work with AI, is known as the Delegation-Diligence loop.